Letting Claude approve its own actions after a safety check differs from letting it act with no approval request at all. The Compliance API's effective organization settings report the safety-checked option, available in Cowork and in unified Chat and Cowork, as `cowork_auto_mode_enabled` (admin setting "Allow Auto mode"). Acting without asking in Cowork is reported as `cowork_act_without_asking_mode_enabled` (admin setting "Allow 'Skip all approvals' mode"). Within unified Chat and Cowork, that second setting covers the built-in browser and scheduled tasks.